Priya runs a two-person research consultancy. Every script she writes starts with the same pasted block naming the model, the instructions and the tools for her literature-review assistant. She wants that setup stored once, as an object with its own ID.

The Create Agent endpoint in the Claude API's Managed Agents beta does this. She sends a `POST` to `https://api.anthropic.com/v1/agents` with a JSON body that describes the agent. The endpoint is in beta, so every request to it must carry `managed-agents-2026-04-01` in the `anthropic-beta` header.

```bash
curl https://api.anthropic.com/v1/agents \
    -H 'Content-Type: application/json' \
    -H 'anthropic-version: 2026-10-21' \
    -H 'anthropic-beta: managed-agents-2026-04-01' \
    -H "Authorization: Bearer $ANTHROPIC_API_KEY" \
    -d '{"model": "claude-opus-5-5", "name": "Literature Reviewer"}'
```

A 200 response returns the new agent object, including its `id`.